**Can the context bar in my Claude Code status line change color as the context window fills? What cutoffs does the example use?**

It can, by comparing `context_window.used_percentage` from the stdin JSON against thresholds in your script. The multi-line status line example for Claude Code uses green below 70%, yellow from 70% to 89%, and red at 90% and above. Test the highest threshold first, as in this Bash excerpt:

```bash
input=$(cat)
PCT=$(echo "$input" | jq -r '.context_window.used_percentage // 0' | cut -d. -f1)
GREEN='\033[32m'; YELLOW='\033[33m'; RED='\033[31m'

if [ "$PCT" -ge 90 ]; then BAR_COLOR="$RED"
elif [ "$PCT" -ge 70 ]; then BAR_COLOR="$YELLOW"
else BAR_COLOR="$GREEN"; fi
```

At exactly 70 the bar is yellow, and at exactly 90 it is red.